**Q: When a connector returns a summary along with the line items, the summary is the safer number to report, isn't it? The system already did the math.**

Anthropic's Small Business plugin tells its skills the opposite. Its "Absent is not zero" file says "A summary object is a convenience, not a source." When a payload contains both a summary and the rows it was computed from, the skill should total the rows itself. The reason the file gives is that several connectors ship summaries that contradict their own rows. In one instance it records, a P&L (profit and loss) summary left out expenses, so the skill concluded zero expenses and a 100% gross margin, while USD 984,591 of expenses sat in the rows below.